"So when do owners ever get the improved prompt?" asks the product manager of a dog-training app. Its assistant on Claude Mythos 5.2 stores each conversation's system prompt and never rebuilds it.

The freeze exists for preserved thinking, the Claude API's check that a replayed `thinking` block matches the system prompt, tools and messages that produced it. It lasts between deliberate boundaries, and there are three at which the prompt is rendered again:

- a new conversation;
- a reset that the user invokes, such as the app's "start over" button;
- a request after compaction that sends no thinking blocks.

The developer declares each boundary in the logs. Someone who later compares two consecutive requests and finds a different `system` value can then see that the change was intended and not mistake it for a bug.